Conductor, Cresta's tool for building agents, began as an internal system. Cresta originally built an early version using Claude Sonnet and Claude Opus, and its purpose was to help internal teams support customer deployments. At that stage the open question was whether Cresta could turn the system into a product that customers could use to build agents directly within the Cresta platform.